A researcher starts installing Claude Code on a lab machine, gets called into a meeting, and the terminal window is closed before the install finishes. Later she learns that the installer ended with exit code 129 and worries that the machine is short of memory or incompatible. The code says something simpler. When the Claude Code install script for macOS and Linux reports `Installation was killed before it could finish` with exit code 129, 130, or 143, something interrupted the install, and a closed terminal is one example.

The fix for those three codes is to run the install command again:

```bash
curl -fsSL https://claude.ai/install.sh | bash
```

She leaves the terminal open this time until the installer is done.